Default effort and the workspace's default inference geo are what a Claude Managed Agents session gets when its model is overridden with nothing but a model name. This holds even if the agent has its own effort level and geo pin, because both are stored in the agent's `model` object and the override discards that object as a whole. To retain them, write `effort` and `inference_geo` into the `model` override of `agent_with_overrides`, the per-session form of the `agent` parameter. The Python SDK example below carries over neither setting.

```python
session = client.beta.sessions.create(
    agent={
        "type": "agent_with_overrides",
        "id": agent.id,
        "model": "claude-opus-5-6",
    },
    environment_id=environment_id,
)
```